**The `description` field in `server.json`**

`description` is the field in `server.json` that says what a Model Context Protocol (MCP) server does when it is published to the MCP Registry (in preview). The Registry limits it to 100 characters, and a longer description fails validation. Keep the text focused on the server's function, as in this example:

```json
"description": "An MCP server for weather information."
```